"Not eligible" is the status under both HIPAA and zero data retention for one kind of Claude Messages API call: the kind that reaches out to remote Model Context Protocol (MCP) servers on the developer's behalf. Data from these calls stays under Anthropic's standard data retention policy instead. To recognize an affected call, look at the endpoint and the body: it is a `/v1/messages` request that carries the `mcp_servers` parameter. The feature behind that parameter is the MCP connector, which is in beta.